Thinking appeared in 22% of Claude Haiku 4.5's requests and in 59% of Claude Haiku 5.5's requests on Anthropic's internal set of 79 agent tasks, even though Anthropic sent no thinking setting for either model. Omitting the setting did not switch thinking off. It left the matter to the per-model settings of Claude Managed Agents, the service that ran the sessions. Results from this task set therefore compare the two models as served, with Claude Haiku 5.5 at `medium` effort.